Claude Fable 5.2 holds the highest score reported on Anthropic's internal agentic-coding benchmark, a set of 370 repository tasks graded by the repositories' own tests. Working alone at `high` effort, it reached 93.5% and cost $5.39 USD per attempt. Claude Opus 5.5 alone, with effort raised to `xhigh`, reached 91.1% at $4.11 USD per attempt. Each of these two results rests on one attempt per task.